**Q: Someone deactivated one of our scoped API keys. I searched the Compliance API for `scoped_api_key_deleted` and got nothing. Where is it?**

Deactivation isn't deletion, so it lands under a different type. In `GET /v1/compliance/activities`, `scoped_api_key_updated` covers a scoped API key being renamed or having its activation state changed, while `scoped_api_key_deleted` appears only for an actual deletion.

If you are also auditing organization services and their keys, include `service_created` (an org service explicitly created), `service_deleted`, `service_key_created` (a new org service key) and `service_key_revoked` in your `activity_types[]` filter.